Priya is a 22-year-old nursing student in the middle of exam revision. Her Claude account has been disabled over indicators of minor activity, meaning signs that someone under 18 might be using it. Her first idea is to give up on the account and start over.

She has a way to get the account back. Anthropic offers the option of age verification, and the link for it is provided in the notification email. Priya opens that email, follows the verification link and completes the check with one of Anthropic's third-party providers, Yoti or Persona. If she passes the age verification process, her Claude account is reinstated. Reinstatement depends on passing, since Claude is only available to people over 18.